**Q: I can construct `ToolAnnotations` with either camelCase or snake_case in the Python Agent SDK, so I assumed I could read the attributes either way too. Is that so?**

Reading is stricter than setting. On the `ToolAnnotations` class of the Claude Agent SDK for Python (the behavioral hints passed to `tool()`), either spelling sets a hint, with snake_case requiring SDK 0.2.140 or later. To read a hint back, match the version of the `mcp` package you have installed:

```python
from claude_agent_sdk import ToolAnnotations

hints = ToolAnnotations(readOnlyHint=True)

# With mcp 1.x:
# hints.readOnlyHint
# With mcp 2.x:
# hints.read_only_hint
```

So `mcp` 1.x calls for `.readOnlyHint`, and `mcp` 2.x calls for `.read_only_hint`. The attribute `.maxResultSizeChars`, the inline size limit for a tool's text result, works on both `mcp` versions.